**Q: We need server-to-server authorization for MCP shipped soon. Realistically, did the people behind the proposal expect teams like us to use JWTs or secrets?**

SEP-1046, the Model Context Protocol (MCP) proposal created on 2025-07-23, was candid about this. It expected implementers who had to ship as soon as possible to most likely use client secrets, because they were already widely supported. JWT Assertions as per RFC 7523 were described as the longer-term direction. The split followed from a practical gap: the proposal recommended JWT Assertions for the OAuth client credentials flow but had not yet specified the JWT contents or JWKS URI discovery. That expectation dates from 2025, so confirm against the current MCP specification before deciding.